**Design note: an MCP server that Claude Code uses in cloud sessions**

This note covers timing for a server whose long tool calls return MCP tasks, which are jobs whose status is checked with `tasks/get` requests. The server suggests a gap between checks through `pollIntervalMs`, in milliseconds.

**Polling is a request, not a guarantee.** In Claude Code cloud sessions and claude.ai chats, status checks can arrive less often than the server asked. The design assumes this schedule:

| Situation | Expected checks |
| - | - |
| New task, `pollIntervalMs` from 1000 to 30000 | Follow the value |
| New task, value below 1000 | Can be raised to 1000 |
| New task, field omitted | At most 10 seconds apart |
| Task a minute old | Can slow to every 10 seconds |
| Task past 10 minutes | Can slow to every 30 seconds |
| Value above 30000 | Can be followed as sent, delaying the result |

The last row sets our ceiling: we never send more than 30000. No server logic depends on frequent checks for an older task.

**Results outlive the job.** Finished results stay available for at least an hour, and longer if we can manage it. When someone exits during a remote server's task and resumes that session later, Claude gets the result only while the server still recognizes the task.

**Connection timing for a plugin-bundled server.** If we ship the server inside a Claude Code plugin, a cloud session may call it before it is connected, for instance right after an idle session wakes. In that case the MCP call starts the server on demand and waits for it to connect.